Meera, a retired accountant in Chennai, wants to look over pizza choices and find a store before her grandchildren visit. She has not decided to buy anything yet, and she wants to know at what point she will have to sign in.

The Domino's India plugin for Claude, which works in India only, draws that line in its marketplace listing. Menu browse and store lookup may work without sign-in. The wording is "may", so the listing does not guarantee that these two will run for a signed-out user. All transactional and personal-data tools require an OTP-authenticated session, meaning one signed in with a one-time password.

In practice, Meera can try looking at the menu and finding a store first. Once she moves to a transaction or to her own personal data, she needs the OTP session. The plugin's tool list includes `manage-auth-otp` and `refresh-auth-token`.